**Why would my own confirmation come back to me on a Managed Agents stream, and what should my Rust code do with it?**

The echo, a `UserToolConfirmation` event, is your signal to run a custom tool call that you allowed. In Claude Managed Agents (beta), when an `AgentCustomToolUse` call is paused and you approve it, store it in a `HashMap` keyed by `call.id` instead of executing it. When the echo arrives, remove the entry for `echo.tool_use_id`. Run the tool only if an entry was there and `echo.result` is `Allow`.

```rust
// after sending an Allow confirmation:
approved.insert(call.id.clone(), call);

// later, as an arm of the match on the stream's events:
BetaManagedAgentsStreamSessionEvents::UserToolConfirmation(echo) => {
    if let (Some(call), BetaManagedAgentsUserToolConfirmationResult::Allow) =
        (approved.remove(&echo.tool_use_id), echo.result)
    {
        run(&call.id, &call.name, &call.input).await?;
    }
}
```

`run` is your helper that executes the tool and sends `user_custom_tool_result`.